Callum is iterating on one Claude Code plugin while a second plugin keeps an open connection to a staging database that is slow to start. He has been putting off every reload, afraid that it will drop the database link. A teammate building on the Agent SDK has a similar worry about swapping the list of servers in the middle of a session.

Neither of them needs a workaround. Plugins can bundle MCP (Model Context Protocol) servers, and on a plugin reload Claude Code keeps the live connections of plugin servers whose configuration is unchanged. As long as Callum leaves the database server's configuration alone, its connection survives. Claude Code does the same when the session's MCP server list is replaced from the Agent SDK without naming those plugin servers, so the teammate can leave them out of the new list.